Every morning, a restaurant manager named Tomasz opens several apps to piece together what the day holds. He would rather see one summary on his iPhone Home Screen.

Tomasz can ask Claude in a chat for a morning digest widget. Custom widgets in Claude for iOS are in beta on the Pro, Max, and Ultra plans and need iOS 26.4 or iPadOS 26.4 or later. For content such as a digest, Claude sets up a scheduled task that supplies what the widget shows. One widget can use only one connected app directly, but a scheduled task can combine content from more.

The digest has a running cost. Each run of the task counts toward his usage limits. Past those limits, the runs use usage credits if he has them turned on.